**PreModelSwitch and unrecognized model IDs**

PreModelSwitch hooks in Claude Code (v2.1.251 or later) are normally filtered by comparing the matcher with the target model's canonical name. When Claude Code can't determine that name, for example for a custom model ID that only your LLM gateway knows, it runs every PreModelSwitch hook regardless of matcher. A hook that blocks should therefore inspect `to_model`, the ID of the model being switched to, in its input and not depend on the matcher alone.